**Got `pause_turn`, dropped the advisor from `tools` on the follow-up, got a 400. Why?**

The advisor call was probably still pending. In the Claude API, the advisor tool (beta `advisor-tool-2026-03-01`) lets the request's model consult a second model, and a consultation can be left unfinished when a response ends. That happens after `pause_turn`, or with `tool_use` in the same turn. While an advisor call is pending, any request that omits the advisor tool from `tools` returns a 400.

Keep the advisor definition in `tools` on the follow-up request so that the pending call still has its tool. Finished consultations are a different case: `advisor_tool_result` blocks sitting in the history cause no error themselves when the tool is absent, as long as the beta header is still sent.